The Claude Cookbook tutorial on Programmatic Tool Calling (PTC), published November 24, 2025, has three tool requirements: Python 3.11 or higher, an Anthropic API key, and the Anthropic Python SDK at version 0.72 or later. PTC is the Claude API capability that lets Claude write code that calls tools in the Code Execution environment. The tutorial's code selects its model through a constant:

```python
MODEL = "claude-sonnet-4-6"
```